**deposition-prep's placeholders for missing quotes**

The deposition-prep skill in Anthropic's litigation-legal plugin tells Claude never to fill the gap when it wants to characterize what someone said but can't find the exact words in the record. Claude paraphrases without quotation marks and attributes clearly, as in the skill's example:

```
Witness previously testified that X [verify against record — Tr. p. __].
```

It marks the placeholder `[verify exact quote — record cite pending]`. Every `[verify exact quote]` must also be flagged in the reviewer note.